Users on the Free plan were included in the rollout of Claude's spreadsheet tool, along with users on every other plan. According to Anthropic's announcement in the Claude changelog, the tool had reached general availability and was "rolling out on all plans, including Free." That tool is Claude Sheets, which builds spreadsheets from a chat request and lets a user and their team keep editing them with Claude.